A data analyst building a spreadsheet-formula explainer lives in PowerShell. She watched a teammate's bash terminal fill in `ant` commands and copied his setup line, without knowing which parts to change for her own shell.

The `ant` CLI, Anthropic's terminal tool for the Claude API, ships a PowerShell completion script, and two details set the command apart from the bash version. The shell argument is `pwsh`, and `'@completion'` is written in quotes. To load completion, she pipes the generated script through `Out-String` into `Invoke-Expression`:

```powershell
ant '@completion' pwsh | Out-String | Invoke-Expression
```

Keeping completion across sessions takes a different line, which appends the script to her PowerShell profile:

```powershell
ant '@completion' pwsh >> $PROFILE
```

She runs the first command to get completion in the window she has open and the second so that later sessions have it too.